EDEN-AMP is the antibiotic design capability of the EDEN by Basecamp Research connector for Claude. It generates novel antimicrobial peptide (AMP) candidates with predicted potency against 11 drug-resistant bacterial strains. Those strains include MRSA, Acinetobacter baumannii and Pseudomonas aeruginosa. The potency attached to each candidate is a prediction, and the capability, like the rest of the connector, is for research use only.